Untested modules, project-wide lint errors, merge conflicts, outdated dependencies and unwritten release notes are the kind of work that developers keep postponing. All five chores can be delegated to Claude Code, the AI-powered coding assistant from Anthropic. From a terminal, the developer types the task as a quoted argument after `claude`. To get an auth module tested and any failing tests fixed, the command looks like this:

```bash
claude "write tests for the auth module, run them, and fix any failures"
```